**Can I put a federation token in the `ApiKey` property?**

*A credential is a credential, right? I was about to assign the token from Workload Identity Federation to `ApiKey` on my C# `AnthropicClient`.*

Assign it to `AuthToken` instead. The Anthropic C# SDK has one property for each kind of credential that you pass explicitly. `AuthToken` takes an access token, and a token issued by Workload Identity Federation is one example. `ApiKey` takes a Developer API key.

```csharp
using Anthropic;

// An access token, such as one that federation issues
AnthropicClient tokenClient = new() { AuthToken = "my-access-token" };

// A Developer API key
AnthropicClient keyClient = new() { ApiKey = "my-anthropic-api-key" };
```

The matching environment variables are `ANTHROPIC_AUTH_TOKEN` for the access token and `ANTHROPIC_API_KEY` for the key.